Tomás arrives at the "Picking the Right Model" workshop at Code with Claude with his own test suite for a contract-tagging tool, and he wants to use it in the live exercise.

That is Option A. He either copies `.claude/skills/eval-audit-and-sweep/` into his eval's repo, or launches Claude Code from the workshop folder and uses `--add-dir` to bring in his eval. Then he pastes the suggested prompt:

> Use the eval-audit-and-sweep skill on this repo. Skip the audit and go straight to the sweep. Find the eval entrypoint, patch in the thinking and effort knobs, confirm the model list and trial count with me, then run the full grid and generate the plots.

The sweep runs his eval over a grid of models, thinking and effort settings. The prompt has Claude confirm the models and number of trials with Tomás before the full grid runs.